**Pointing teammates to a web page**

Hana leads onboarding for new engineers. Her Claude Code mod opens a pane of tips, and she wants one line that names a web page and gives its address. So far she has been gluing a name and an address together in a single string.

Among the elements that a mod draws its interface from, `Link` is the one for a URL. It takes an `href` and a `label`, and draws the label first with the URL after it:

```javascript
Link({ href: 'https://code.claude.com/docs', label: 'Claude Code docs' })
```

In the terminal, this JavaScript produces one line: the words Claude Code docs, followed by the address as text in gray. Hana should not promise that clicking works for everyone, because whether a click opens the URL depends on the terminal that each user runs.